`not_yet_available` is a `content_unavailable` reason on the Compliance API's local session messages endpoint (GET `/v1/compliance/apps/sessions/local/{local_session_id}/messages`). It means the turn was recorded less than about four hours ago and storage did not return its content, for example because the content has not arrived yet. Arrival is not guaranteed. A later read may return the content or a different reason, and a turn still missing after about four hours reads `not_captured`.